**`/rate-limit-options` in Claude Code**

`/rate-limit-options` shows ways to keep working after a claude.ai usage limit blocks a request in Claude Code. The menu offers three routes: wait and continue automatically when the limit resets, add usage credits, or upgrade your plan. The command requires a claude.ai subscription. The rows for waiting and continuing have their own version condition, Claude Code v2.1.234 or later.